**Guide: which level switched Claude on in a Slack channel?**

In the Anthropic Terraform provider (public beta), the `anthropic_beta_claude_tag_slack_channels` data source reports whether Claude is on in a channel as `items.settings.enabled`. The nearest settings level that sets the value decides it, and `items.sources.enabled` names that level. With the optional argument `include_inherited` set to `true`, `settings` holds what applies once the levels above the channel are counted, and every member of `sources` names the level its value comes from.

`items.sources.enabled` has six read-only attributes, and what can be read next depends on which level supplied the value.

- **If it is `slack_parent_channel`,** read its `slack_channel_id`. This is the parent channel's identifier and starts with `slch_`.
- **If it is `slack_workspace`,** read its `slack_workspace_id`. This is the workspace's identifier and starts with `slws_`.
- **If it is `slack_channel`,** read its `slack_channel_id`, the channel's identifier, with the `slch_` prefix.
- **If it is `slack_grid_channel`,** look in its nested `slack` block for Slack's own identifiers.
- **If it is `default` or `slack_default`,** expect no identifier, because the schema lists no nested attributes for these two.

The same six names apply to `items.sources.environment_id`, which traces the environment that Claude's sessions run in: `default`, `slack_channel`, `slack_default`, `slack_grid_channel`, `slack_parent_channel` and `slack_workspace`. Its `default` and `slack_default` attributes also have nothing nested under them in the schema.

Empty nested schemas appear in one more place worth knowing. The four options of `items.settings.reply_mode`, which governs how Claude takes part in the channel, are `always_awake`, `automatic`, `mention_only` and `thread`, and none has attributes listed.